**Unlinking is not self-service**

Unlinking a cloud account or project from an Anthropic organization is something you can't do yourself. Such links are part of setting up user profiles, which attribute Claude requests to end customers, on some cloud platforms. Settle on the right organization before creating any link. If your end customers are offered zero data retention (ZDR), also work out with your Anthropic account team how traffic will be separated, and do that ahead of linking as well.